**Blocking Opus 5 while leaving Opus 5.5 selectable**

Suppose an organization wants Claude Code users off Opus 5 but still able to pick Opus 5.5. The obvious entry, `"claude-opus-5"`, is too broad, since an ID lacking a minor version also catches later minor versions, Opus 5.5 among them. The narrow spelling is `"claude-opus-5-0"`, with the explicit zero. Either string goes into the `deniedModels` array in managed settings, which Claude Code supports from v2.1.283; other settings files are ignored for this key.